Marisol runs a two-van landscaping company and wants Claude to help her get back to new inquiries faster. Before she sets anything up, she asks what tends to go wrong when software responds to prospects quickly while she is out on a job.

Anthropic's Small Business plugin, in the GitHub repository anthropics/knowledge-work-plugins, includes a skill called speed-to-lead, and that skill carries a reference file written for her question: `small-business/skills/speed-to-lead/reference/gotchas.md`. The file lists failure modes "that cost real leads or real reputation," such as generic acknowledgements, invented calendar slots and drafted prices. Each entry says why the mistake matters and contrasts a bad approach with a good one.

The file states its own reason for existing: "This skill acts fast and unattended, so its mistakes reach people before anyone can catch them."